If a workflow supplies federation inputs and a static credential together, the static one wins and federation goes unused. To make sure the GitHub OIDC token exchange actually happens, the step should leave out both `anthropic_api_key` and `claude_code_oauth_token`. This precedence rule applies to Workload Identity Federation in Claude Code Action (`anthropics/claude-code-action@v1`), and its setup guide says not to combine the two.